In a public repository, Claude Code can leave the commit to you when you ask it to open a pull request with `/ship`. Make that commit by hand, choosing any branch except the default one. People working in VS Code or the Desktop app should also move to a terminal session before repeating `/ship` with unchanged arguments. Two messages signal this case: `For a public repository /ship doesn't commit anything for you` and `from this window /ship doesn't push to a public one`.